In the Messages API on Microsoft Foundry (hosted on Azure), interleaved thinking has a beta tier that contains one model, Claude Haiku 4.5. Interleaved thinking lets a model reason after a tool returns and before its next step. Claude Haiku 4.5 does this only when the request uses both the beta and extended thinking, a mode that is deprecated. No other model has beta status for the feature on this platform.